**One dialog, two platforms: reading the Connect storage screen**

Two administrators are connecting Google Cloud Storage buckets for customer-owned storage, the Enterprise Frontier Safeguards (EFS, beta) feature that keeps Sealed Safety Data in the customer's cloud account. Priya works on Claude Platform. Tomás uses Claude Models on Google Cloud (Anthropic managed).

Both begin on the Data retention page of the Claude Console (platform.claude.com/data-controls/retention), signed in to the Anthropic organization whose workspaces will use the bucket. Each selects **Organization** at the top and clicks **Connect storage**.

Priya selects **Google Cloud Storage** as her provider. Had it read **Not available yet**, or had **Connect storage** been missing or unavailable, her next step would have been to contact her Anthropic account team.

Tomás should get no provider question. His dialog is supposed to arrive with the number of the project whose organization will use the bucket already filled in. It asks for a provider instead, which means he is in the wrong organization. He reopens the Claude Console from that project and the number appears.

From here the screens match. Priya enters her project number and Tomás checks his. Each supplies a new bucket name that is unlikely to be in use, and keeps `us-east5` under **Google Cloud region** or picks another supported region. They proofread before clicking **Continue**, because afterward those three values change only by deleting the storage destination and connecting it again.

Next they select **Terraform** and enter the project's ID, a different value from the number. They download `customer-bucket-setup-gcs.tf` into an empty folder and run the commands there, using the two `terraform` commands that the dialog shows with their own values.